Definely, iManage, TopCounsel and Solve Intelligence are connectors that Claude for Legal ships in the default `.mcp.json` of more than one plugin. CONNECTORS.md lists Definely and iManage with commercial-legal and corporate-legal. TopCounsel is listed with commercial-legal, corporate-legal and litigation-legal, and Solve Intelligence with corporate-legal and ip-legal.